**Q: I want to alternate turns between Claude Fable 5.2 and Claude Opus 5.6 on one history. Do both see all the reasoning?**

Only one of them does. Claude Opus 5.6 reads thinking blocks (the reasoning you send back from earlier turns) written by Claude Fable 5.2 or Claude Mythos 5.2. Those two models can't read Opus 5.6's blocks. In fact, no model other than Opus 5.6 reads them.

So on Opus 5.6 turns both models' thinking is available, and on Fable 5.2 turns the API drops the Opus 5.6 blocks, unbilled and without an error. The link also stops at version 5.2: Opus 5.6 can't read blocks from Fable 5.1, Mythos 5.1, Fable 5, or Mythos 5. Send one shared history either way.